Restaurant owners who use a purchasing app want it to reorder produce from wholesalers. The wholesalers have web shops but no programmatic interface, so the app's developer has been maintaining a separate scraping script per shop, and each redesign breaks one.

All of this work takes place inside webpages, which is what the browser use tool on Claude Platform is for. Claude Sonnet 5 supports it under the identifier `browser_toolset_20260801`. The name is easy to confuse with the computer use identifiers that Claude Sonnet 5 also supports, `computer_toolset_20260801` and `computer_20251124`; the browser toolset is the one aimed at tasks within webpages. One prompting detail is relevant if the app runs with thinking disabled: Claude Sonnet 5 is then less likely to reach for tools, so the system prompt should include an explicit nudge to use them.